`LLM_GATEWAY_KEY` is an example of a valid variable name for a model gateway key on a Kubernetes install of self-hosted Claude Managed Agents. The name is given in `inference.credentials`, as in `env: { var: LLM_GATEWAY_KEY }`, and it takes capital letters, digits and underscores. It also can't be a name that the server chart or the server uses for another purpose. The chart refuses such names, and `HTTPS_PROXY` is one of them.